Omar is building the chat window for a property manager's maintenance assistant. His Python code assumes that each reply from Claude is either words to display or a request to run a function. As a result, the window shows Claude's explanation, yet the reminder never gets set.

The assumption is the problem. A single assistant message from the Claude API can contain multiple blocks, which are the separate pieces of content inside a message. A TextBlock holds explanatory text, and a ToolUseBlock requests a call to a tool, meaning a function the application runs for Claude. In the reminder example from the Claude Academy course "Building with the Claude API", each assistant message shown pairs a TextBlock with a ToolUseBlock. Omar's code should look at every block in the message, displaying the text and passing the requested tool name and input to his router function.